A market-research firm with no Legacy Zero Data Retention (ZDR) arrangement summarizes survey answers in bulk with the Batch API on Claude Platform. A developer drawing the firm's data-flow diagram assumes that these bulk jobs are handled entirely on the firm's side, since the workspace uses the firm's own storage and reviewers.

That setup is Enterprise Frontier Safeguards (EFS), and the diagram needs a correction. Anthropic stores Batch API batches regardless of whether Anthropic Human Review is on or off. Anthropic Human Review is the review of automated safety monitoring findings by a small team at Anthropic, and it is always off under EFS.

The storage rule applies in EFS workspaces as well. There is a second consequence there: the firm's own team can't review batch requests. The developer marks batches as stored by Anthropic and outside what the firm's reviewers can examine.